On Claude Models on Google Cloud (Anthropic managed), OpenTelemetry tracing extends to Managed Agents as well as to the Messages API, with all models covered for each. OpenTelemetry is a vendor-neutral standard that most observability platforms support, and its traces help with debugging failed or slow requests. The words "Anthropic managed" matter here, because the separate offering Claude Models on Google Cloud (Google managed) lists OpenTelemetry support for the Messages API only.